Colleagues in non-technical roles at Rakuten can contribute to coding projects without editing code directly, and General Manager of AI for Business Yusuke Kaji credits a terminal interface for that. He said the same tool serves as a safety guardrail, on the condition that it has appropriate context and coding guidelines. The tool is Claude Code, which Rakuten asked its non-engineers to use, as Anthropic's customer case study records.